# Who fixes it? Finding the owner of a faulty Claude Code permission rule

Claude Code takes permission rules from settings files, command-line flags, and managed settings, which an organization deploys. A rule has to be corrected at its source, and the short rows under the startup banner of an interactive session don't name that source:

```text
⚠ Deny rule Bsh matches no tool · check for typos
⚠ Deny rule Write(docs/**) never matches · use Edit(docs/**)
```

The first row flags a deny or ask rule with a tool name Claude Code doesn't recognize, so Bash is unaffected until `Bsh` becomes `Bash`. The second flags a deny or ask path rule on `Write`, `NotebookEdit`, `MultiEdit`, or `Glob`. Allow rules of that second kind produce no row, and the full warning lands in the debug log.

There are two ways to learn the origin. Running `/permissions` and selecting the rule shows it in the details. The full "is not matched by file permission checks" warning also gives it in parentheses, alongside the rule and its replacement.

- **`From project local settings`, or a settings file path:** edit that settings file.
- **`From CLI argument` (shown for a `--disallowedTools` value), or the `--allowed-tools` or `--disallowed-tools` flag in parentheses:** edit the flag value.
- **A `claude-settings-<hash>.json` path that doesn't exist on disk:** this stands for an inline `--settings` value, so edit the JSON passed to that flag.
- **`From enterprise managed settings`, or `managed policy settings` in parentheses:** you can't change the rule or clear the warning yourself. Forward the row or warning to whoever maintains the managed settings.